**Beginner question: I added a few repos and files to a Claude Managed Agents session and lost track. Is there a way to check, and then take off the repo I no longer need?**

Yes. In Claude Managed Agents (beta), those attachments are session resources, and three endpoints cover the job.

1. ListResources, `GET /v1/sessions/{session_id}/resources`, lists the resources attached to the session.
2. GetResource, `GET /v1/sessions/{session_id}/resources/{resource_id}`, fetches a single one.
3. DeleteResource, `DELETE /v1/sessions/{session_id}/resources/{resource_id}`, removes that resource from the session.

Steps 2 and 3 share a path and differ only in the HTTP method. The Python and TypeScript methods are `list`, `retrieve` and `delete` under `client.beta.sessions.resources`. Go names them `List`, `Get` and `Delete` under `client.Beta.Sessions.Resources`. The SDKs set the `managed-agents-2026-04-01` beta header for you.